**"Building Powerful Agents with the Claude Agent SDK"**

"Building Powerful Agents with the Claude Agent SDK" is the title of the README in the `claude_agent_sdk` directory of Anthropic's claude-cookbooks repository on GitHub. The directory holds recipes, written as notebooks, for building agents with the Claude Agent SDK. Their range runs from the core fundamentals of the SDK through multi-agent orchestration to production deployment. The README links the SDK's name to its Python repository, `anthropics/claude-agent-sdk-python`.